`SecureRandom().nextBytes(bytes)` is the call that supplies the randomness for the code verifier in the Android Kotlin example of the PKCE guide in the Zoom plugin's OAuth skill. The Zoom plugin is a partner-built plugin in Anthropic's knowledge-work-plugins GitHub repository. The call fills a 32-byte array, and `android.util.Base64` then encodes those bytes into the verifier string with the URL-safe, no-wrap and no-padding flags. PKCE stands for Proof Key for Code Exchange, an OAuth 2.0 security extension for public clients.

```kotlin
import java.security.SecureRandom
import android.util.Base64

val bytes = ByteArray(32)
SecureRandom().nextBytes(bytes)
val verifier = Base64.encodeToString(bytes, 
    Base64.URL_SAFE or Base64.NO_WRAP or Base64.NO_PADDING)
```